Take a member of a Claude Console organization who can use two workspaces, such as one per team. That person has three roles in total. One applies to the organization itself, for example developer or admin, and is called the organization role. The remaining two come one from each workspace that the person can use, and they are workspace roles.